FDE App, a plugin in the Claude marketplace described in its listing as a Forward Deployed Engineer for a company, includes one connector and six named components. The components are consult, help, map, plan, scope and start. The connector, listed separately from those six, is called "Fde App".